A developer splits his support bot into several specialised agents, then sees conversations break whenever one agent passes a customer to the next. He asks whether a design with several agents can be made dependable enough to sell.

Vambe, a Chilean startup automating sales chats, ran into the same weak point. Its Claude Platform case study named reliable AI-to-AI handoffs, where one agent passes work to another, as the most significant improvement with Claude. Multi-agent reliability rose to over 95%, and the average number of agents per platform increased from 1.0 to 2.3. Co-founder Diego Chahuán said: "Claude turned our multi-agent architecture from a technical limitation into our main competitive advantage." The case study names Sonnet 3.5 and Claude Opus 4.5 as versions used at Vambe.